**Engineering diary: three weeks of tuning a pull-based Claude ticket router**

*Week one.* I connected our Claude ticket classifier to the help desk the easier way, with a pull-based integration. My code retrieves the latest tickets on a schedule and routes them as part of that pull. I set it to run once an hour.

*Week two.* An agent asked why a refund request sat unrouted for most of an hour. The cause is the design: a pull-based service routes tickets at pull time, so anything arriving just after a pull waits for the next one. A push-based service would behave differently, since it classifies and routes after the ticket system sends it a webhook event, a notification to the service's public endpoint. My frequency was too low, which is the condition under which pull-based routing might be overly slow. I changed the schedule to every five seconds.

*Week three.* Most pulls now come back empty, particularly overnight. This is the opposite failure: with the frequency too high, the router might make unnecessary calls to the support ticket system, and mine does. The setting is a trade-off in both directions, so I am comparing how often tickets arrive with how long agents can wait, and I will pick an interval between the two extremes.

*Side note.* Changing the schedule alters when a ticket is routed, not how well its intent is classified. For that separate job I bookmarked the classification recipe at https://platform.claude.com/cookbook/capabilities-classification-guide, which has more example code and detailed eval guidance for building a classifier with Claude.